**Wasmtime as an any-language sandbox for MCP code mode**

Wasmtime is the example runtime for sandboxing any language in Model Context Protocol (MCP) programmatic tool calling, the pattern (also called code mode) where a model writes code that calls MCP tools. The approach is to compile the code to Wasm and run it with capability-based security. Rust, C and Go are the host languages listed for it. Like the other runtimes in MCP's client best practices, Wasmtime appears as an example rather than an endorsement, so evaluate its maturity for the use case.